# Worked example: a Python status line for Claude Desktop on 3P

The `sessionStatusLine` key ("Status line", since 4.4212.0, off unless set) tells Claude Desktop on 3P, the app in third-party mode, to run a program and show its first printed line above the message box. The program runs on the user's device as the signed-in user. It is started when a session opens, when a turn ends or its result arrives, when the app regains focus and when the model changes.

Each run receives one JSON line on standard input:

```json
{"session_id": "…", "model": {"id": "…", "display_name": "…"}, "cost": {"total_cost_usd": 1.24}}
```

This Python script for macOS or Linux prints the model name and, when there is one, the cost estimate:

```python
#!/usr/bin/python3 -I
import json
import sys

data = json.loads(sys.stdin.readline())
name = data.get("model", {}).get("display_name", "Claude")
usd = data.get("cost", {}).get("total_cost_usd")
cost = "no estimate" if usd is None else f"about ${usd:.2f}"
print(f"\033[36m{name} | {cost}\033[0m")
```

The `-I` on the first line starts Python isolated, because an interpreter can load code from the user's folders. Claude does not check the interpreter named on a `#!` line, so keep that out of users' reach as well. A compiled program is the alternative.

Both lookups tolerate missing data, since fields with no value are left out. `cost` holds only the session's estimated cost in USD, while `inferenceModelPricingEnabled` is on, and it is for display only. An absent `cost` means that no estimate exists, so printing $0.00 would be wrong. The script also opens no files, and a file path must never be built from the input values.

Claude shows the first non-empty line, up to 200 characters. ANSI codes 31 to 36 and 91 to 96 set the color, and the script uses 36. Claude stops a program that goes past 10 seconds or 64 KiB of output.